**Claude's watching my PR and pushing fixes, which is great, but I keep flipping over to GitHub to see what it did. Any way to stop doing that?**

Ask for a report after every push. When Claude Tag is watching a pull request and addressing CI failures or review comments, it can post in the Slack thread each time it pushes. Include a sentence like this in the request:

```text wrap theme={null}
Post here after each push saying what changed and why.
```

The thread then becomes a running account of the pull request's progress, and you can follow along in Slack without opening GitHub to check on it.